Sofia has finished a server that lets Claude work with her company's event-ticketing product. Customers currently get the address from a help article, and she wants it to appear where Claude users browse for such tools.

That place is the Claude Connectors Directory, and the route has a set order. Sofia starts with the connector pre-submission checklist, then submits her connector. Anthropic scans the submitted server automatically for policy compliance and, by default, approves it as a Community connector, the label for third-party connectors that are screened but not reviewed in depth. Approval isn't the last step: Sofia then publishes the connector herself. Anthropic may later escalate listings flagged as highly useful to Claude users to Verified review, and no separate application exists for that label.